Over several turns of conversation, a data analyst named Kwame has an agent clean a set of files, and he wants the agent to keep the same virtual machine from one message to the next. His team runs sessions with the Vercel self-hosted sandbox quickstart from `anthropics/claude-quickstarts`.

The team needs to attach a Vercel KV store, with `KV_REST_API_URL` and `KV_REST_API_TOKEN` set. Once those are present, the webhook function `api/webhook.ts` does three things. It records the mapping `session_id → sandbox_id`. On the next `run_started` event for that session, it reuses the sandbox if it is running. It also calls `extendTimeout()`, so an active session keeps its VM across turns. The external store is required for this because Vercel Sandbox offers no tag or get-by-name API for finding an existing sandbox.